# Tabletop exercise: an API key appears in a public repository

**Scenario.** A developer accidentally pushes a Claude API key to a public repository. The key belongs to a Claude Platform organization that has IP allowlisting turned on. This beta feature accepts covered requests only from IP ranges that the organization trusts.

**What happens when a stranger tries the key?** Anthropic takes the public IP address of each covered request and compares it with the organization's list. The stranger's address isn't listed, so the request is denied. A call to the Messages API comes back as a 403 `permission_error` with this message:

```
Your IP address isn't in this organization's allowed range.
```

**What did the list gain the team?** The exposed key is much harder for an attacker to use, which can prevent data leaks and makes a bill for abusive use less likely.

**Who maintains the list?** An organization admin or owner sets the ranges in settings, and one list applies to the whole organization. The Admin API can also change it from the team's own systems.

**What remains open?** The allowlist restricts where a key works and says nothing about how long it works. Setting a short key expiration, or moving to Workload Identity Federation, which replaces keys with short-lived tokens, is safer than allowlisting alone.

**Is every workload protected?** Suppose the team also uses Claude in Amazon Bedrock. The allowlist doesn't apply there, and the same exception holds for Claude Platform on AWS, Claude Models on Google Cloud, and Claude in Microsoft Foundry.

**Caveat for the exercise notes.** The beta is offered under the customer's agreement with Anthropic, such as the Commercial Terms of Service and the Service Specific Terms. Settings and behavior can change while it lasts.